**What is TheySaid in the Claude marketplace?**

TheySaid is a plugin listed in the Claude marketplace for running AI-powered usability tests, meaning tests that look at how easily a product can be used and where people might get stuck. Its listing describes it this way: "Run AI-powered usability tests on any live app, prototype, or design and get actionable insights, all from your chat". The thing under test can be a shipped app, a prototype or a design, and both the test and the insights it returns are handled from the chat with Claude.